A market-research firm runs an agent that usually compares a handful of competitors, but some weeks it must read hundreds of product brochures. The developer wonders whether a separate switch must be found for the large jobs.

In Claude Managed Agents (beta), dynamic workflows fit: a workflow run handles work with many pieces better than a roster of listed helper agents does. On an agent whose `multiagent` block has type `multiagent_20261001`, workflows are on unless `workflows` is `{"type": "disabled"}`. The recommended setup states the choice explicitly and adds a `system` prompt line saying when to start a run. In Python:

```python
client.beta.agents.create(
    name="Research lead",
    model="claude-opus-5-6",
    system="When there are hundreds of brochures to review, start a workflow run.",
    multiagent={"type": "multiagent_20261001", "workflows": {"type": "enabled"}},
)
```

If the firm asked to keep the agent's cost down, or not to use workflows, the developer would write `"workflows": {"type": "disabled"}`. Amazon Bedrock accepts only the older `coordinator` type, which cannot start workflow runs.